Returning `{ allow: true, reason: '...' }` does not let a connection through in the Anthropic Sandbox Runtime: it is denied, the supplied reason is dropped, and the violation line shows `user denied`. A plain `false` produces the same generic text, as does any other unrecognized value, truthy or falsy. A custom reason is reported only from an object that says `allow: false`. The single value that permits the connection is `true`. These rules govern the answers of the ask callback (`SandboxAskCallback`), the function passed as the second argument to `SandboxManager.initialize`.